Refunds, transactions, shipment tracking and subscriptions each have tools in one Claude marketplace connector, among them `create_refund`, `list_transaction`, `get_shipment_tracking` and `cancel_subscription`. The same tool list also covers products, disputes, invoices and orders. All of these belong to the PayPal MCP server, a Model Context Protocol server that enables AI agents to interact with the PayPal platform.